# Decision guide: will this Claude Desktop session follow the console's Claude Code JSON?

The Enterprise Admin Console has the **Desktop 3P** fields and also a JSON object on its **Claude Code** page. How much of that JSON applies in Claude Desktop depends on the kind of session.

**Is it a task or chat in the Claude tab?** It follows only the Desktop 3P fields and, in Claude Desktop 20.24353.0 or later, some `env` variables that reduce telemetry to Anthropic. For an organization on the Claude API, `DISABLE_TELEMETRY` set to `1` keeps new tasks and chats out of the Claude Code metrics in Claude Console. To stop product analytics, use the **Block nonessential telemetry** switch on **Telemetry & updates**.

**Is it an SSH or WSL session?** Rely on the Desktop 3P fields. From 20.24353.0, five `env` variables also apply unless a launcher on the host drops them: `DISABLE_TELEMETRY`, `DO_NOT_TRACK`, `DISABLE_ERROR_REPORTING`, `CLAUDE_CODE_DISABLE_NONESSENTIAL_TRAFFIC`, and `CLAUDE_CODE_DISABLE_WEB_FETCH`.

**Is it a Code session outside SSH and WSL?** The JSON's hooks and restrictions apply from 19.56994.0. From 20.24353.0, the session follows those five variables, plus variables that turn off a feature (`CLAUDE_CODE_DISABLE_BACKGROUND_TASKS`) and timeouts and size limits (`BASH_MAX_TIMEOUT_MS`).

**Does the computer have Claude Code managed settings?** These are settings deployed to the computer, such as a `managed-settings.json` file. Code sessions there ignore most of the JSON until you add this to those settings:

```json
{
  "parentSettingsBehavior": "merge"
}
```

The five variables above apply even without `"merge"`. If the managed settings set `allowManagedHooksOnly` to `true`, copy your hooks into them, because the JSON's hooks don't run in Code sessions on that computer.